**Unmoved sandboxes can break while GKE serves both APIs**

Serving `v1alpha1` and `v1beta1` side by side doesn't make a Google Kubernetes Engine (GKE) cluster safe for self-hosted Claude Managed Agents sandboxes left on `v1alpha1`: they can break. In that state, hold upgrades and carry out the move to `v1beta1` right away. An older cluster, where GKE serves `v1alpha1` for the Agent Sandbox add-on, also needs upgrades held first, with the move following. The dual-API range begins at 1.36.3-gke.1767000 and stops just short of 1.37.2-gke.1325000; anything before 1.36.3-gke.1767000 is the older case.